`skill-invoke` and `dependency` are two connection types in the code map template of the playground skill, part of Anthropic's Playground plugin. A connection type determines how a line between two components is drawn on the architecture diagram. `skill-invoke` represents plugin or skill activation and is drawn in orange (#f97316) with a long dash (8,4). `dependency` represents import/require relationships and is drawn as a dotted gray (#6b7280) line.